The `compaction` block is what the Claude API returns in a response when compaction, its beta server-side summarization of earlier context, takes place (Fable / Mythos 5/5.1/5.2, Opus 4.6+, Sonnet 4.6+). That block must be passed back on subsequent requests. In the TypeScript SDK, preserve it by storing all of `response.content` as the assistant turn, not only the text.

```typescript
// messages is the conversation history array
messages.push({ role: "assistant", content: response.content });
```